An application that calls Claude through Converse on Amazon Bedrock (bedrock-runtime) cannot use the beta Resumable Messages feature, because bedrock-runtime offers it only through InvokeModel. Location matters as well. A workload that runs in AWS GovCloud has no access to Resumable Messages, whether it uses Amazon Bedrock or Amazon Bedrock (bedrock-runtime).